The scaffold file `runner-scaffold.mjs` gives the `/claude-api` eval workflows a runner (the script that executes eval cases against a Claude-powered app) with two assertions already switched on. The first covers which model served the requests. The second covers request retries, which must back off with jitter and be counted. These defaults belong to the scaffold alone, so a runner that the user wrote or supplied has to be checked explicitly for both properties before round 1 of hill-climbing.